Anthropic's DeepResearch Bench II scores come on two bases, and a reader needs to know which one a number uses. The first averages the 44 tasks that every model-and-effort setting answered and that the judge, Claude Opus 4.6, graded in full. The second covers the whole 50-task subset of this research benchmark. On that wider basis, an attempt that was refused or stopped earns 0, and one answered attempt that the judge graded only partly stays at its partial score.